An event-planning assistant tracks which caterer quoted which menu across a long conversation. After Claude condenses the early discussion, the organizer asks about a quote from the first day, and the developer finds that the summary left the quote out.

The app uses compaction on demand, the Claude API beta in which the application requests a server-written summary of older turns through the `compact-2026-09-04` header and the top-level `compaction` parameter. On-demand compaction accepts a custom summarization prompt, meant for cases where the default summary drops something a later turn needs.

His prompt replaces the default one. It is not added to it, so it has to describe the summary he wants, for example: "Summarize the event plan and decisions so far, and list every caterer with its quoted menu and price." Claude still writes the summary on the server, following his prompt.